**The Endgame Plugin for Claude: An Overview**

Endgame is a plugin in the Claude marketplace, listed at claude.com/marketplace/plugins/endgame. According to its listing, it lets people use their Endgame customer and prospect context to prepare for meetings, write follow-ups, review pipeline and calls, map stakeholders, summarize customer evidence, and more.

The plugin has two kinds of parts. One is a connector, itself named Endgame, which connects to app.endgame.io. The other is a set of seven skills, each described by the job it does and the requests it is meant for: account-brief, call-review, customer-evidence, meeting-follow-up, meeting-prep, pipeline-review and stakeholder-map.

Two of these skills show how the work is divided. The account-brief skill produces what the listing calls a "source-backed account brief" for GTM (go-to-market) work. It is intended for a user who asks for an account overview, an account brief, account research, account prep or an account strategy snapshot.

The stakeholder-map skill is concerned with people. It builds a stakeholder map, or updates one, and the map can cover an account, an opportunity, a renewal, an implementation, a buying committee, an executive relationship or a deal team. Questions such as who is involved and who to engage are the ones it is meant to answer.

Both skills can take an account as their subject, but they return different things: account-brief delivers a brief about the account, while stakeholder-map delivers a map of its stakeholders.